**Are `Invoice Parser 2` and `claude-invoices` OK as values for an Agent Skill's `name`?**

Both break a rule. The `name` field in the YAML frontmatter of `SKILL.md` may contain only lowercase letters, numbers and hyphens, so the capitals and spaces in `Invoice Parser 2` rule it out, though the digit is fine. `claude-invoices` uses legal characters but contains a reserved word. The reserved words are `anthropic` and `claude`, which is why names such as `anthropic-helper` and `claude-tools` are to be avoided too. A version that passes both checks:

```yaml
name: parsing-invoices
```

Two further limits apply to `name`: a maximum of 64 characters, and no XML tags.